MCP prompts, in the Model Context Protocol, define reusable sets of user and assistant messages. An MCP server holds the definitions, and MCP clients invoke them. A prompt can take arguments, so the same set of messages serves many requests: a "format" prompt with a `doc_id` parameter, for example, can be invoked for whichever document the client names.